Filtering for the word `denied` returns zero rows. A brewery's developer is summarizing how employees' connector requests in Claude Enterprise were settled this quarter, working from the Compliance API's Activity Feed, and he knows several were turned down.

The feed uses a different word from the request status. The activity is `admin_connector_request_resolved`. Its `decision` is `approved` when a key approves a request, and `dismissed` when a key or an owner denies one. `resolved_count` tells how many waiting members the decision answered, so one event can settle several people's requests. His filter should match `dismissed`.

Two cautions apply. Setting a block also records `dismissed`, and an owner's approval in claude.ai normally records only `mcp_server_created`. The feed needs a key with `read:compliance_activities` or `read:org_audit`. Decisions by key go through the Connectors API, in beta for Claude Enterprise and unavailable with HIPAA readiness enabled.